**Shortcuts to refuse when wrapping up a Python upgrade to `anthropic` 1.x**

Late in a move from 0.x to 1.x of the `anthropic` Python SDK, three shortcuts make the work look complete while leaving a question open.

**Silencing the Bedrock error with a plausible region.** `AnthropicBedrock()` and `AsyncAnthropicBedrock()`, the clients for Amazon Bedrock, raise `ValueError` at construction on 1.x when no region is configured. Adding `aws_region="us-east-1"` removes the error and resembles 0.x, which warned and fell back to that region. The edit is still a guess unless someone confirms that the application was really using the old implicit default. Without that confirmation, flag the call as needing `aws_region=` or `AWS_REGION` and let its owner supply the value.

**Waving through the remaining search matches.** Repeating the searches for old patterns will often still return results, and each one needs a stated reason. Acceptable reasons include `httpx` used for something unrelated to the SDK, `Raw*` names, and a model class passed as `output_format=` to a helper method. The last reason is narrow. This helper call is fine:

```python
with client.messages.stream(..., output_format=Order) as stream:
    message = stream.get_final_message()
```

A schema dictionary passed as `output_format=` to `client.beta.messages.create(...)` is different, and moves to `output_config={"format": {...}}`.

**Trusting the requirements file as proof of what is installed.** An edited pin shows intent only. Once 1.x is installed in the environment, run:

```bash
python -c "import anthropic, httpx2; print(anthropic.__version__)"
```

A printed version shows which SDK release is present and confirms that both packages import. `httpx2` is the maintained fork of `httpx` that 1.x uses as its HTTP layer.